**How per-developer session names are encoded**

The `session_name` key in a Claude apps gateway `assume_role` block names each developer's AWS assumed-role session after their email or user ID, with two adjustments. ASCII letters, digits and the characters `_+,.@-` pass through unchanged, while any other character is written as `=XX` hex, one group per UTF-8 byte. If the name is longer than 64 characters, the gateway turns it into a prefix plus a hash.